**Choosing between two Foundry scopes for per-user sign-in**

For per-user sign-in to Foundry from the Claude Office add-in, the scope to set is `cognitiveservices.azure.com/.default`, even though a Foundry resource accepts a second audience too. That other scope is tied to a different kind of authentication: the credential-based SDK flow of `DefaultAzureCredential`, `az login` and service principals, where no app-registration delegated permission is involved. Admins are likely to meet it in Microsoft's SDK and managed-identity docs, where it appears as `https://ai.azure.com/.default`.